Exploration first, tool-building second and porting last: that was the order in which one person let Claude work when reviving a Visual Basic 6 online role-playing game from 1999. Claude looked through the original game and made its own tools before moving it to a modern stack, and the move is said to have involved remarkably little friction. This account comes from the description of "Era Online: Resurrecting a 1999 MMORPG with Claude Code", a session of Code w/ Claude 2026.